# Worked Example: An /alts-brief Request That Reaches Beyond Alts

Suppose an advisor using Anthropic's Claude for Financial Advisors plugin runs /alts-brief for a household and adds that they want the whole picture for a meeting and plan to hand the client one page. This is the household's first brief, and the advisor has given no cash-buffer threshold. The skill's instructions lead Claude through the following.

**Writing the file.** The brief goes to markdown before anything else is delivered. Claude finds that the file it is about to write already exists in the working folder, so it asks whether to replace it and does not overwrite without the advisor's say-so. Since client data is inside, the contents are limited to what this review needs.

**Stating the scope.** The request covers more than alternative investments, so the brief says that it covers alts only. It points to /portfolio-rebalance-review for the full multi-asset drift review and rebalance prep.

**Listing open questions.** With no earlier brief, the lookback defaulted to trailing 12 months, and Claude assumed a cash buffer in order to weigh capital calls against cash. The "For the advisor" list therefore asks which window to use and what the advisor's threshold is. It also asks whether the firm counts unfunded commitment toward the alts target. Had the run left two positions unmatched, a platform `NOT CONNECTED` beside one that answered, or cells marked "— pending [source]" or "not available", each would add a question: whether the positions are one fund, whether anything is held on that platform (an upload or paste adds it), and what those cells still need.

**Handling the client page.** The brief is an advisor-facing prep document and has not been pre-cleared as client communication. Claude recommends running the part to be shared through /compliance first.